**Recording each place an entity is registered**

One company can be registered domestically in one jurisdiction and as a foreign entity in others, and abroad a local agent may handle its compliance. The entity-compliance skill in Anthropic's claude-for-legal corporate-legal plugin captures this per place with six fields: `state`, `qualification`, `qualified_date`, `agent_managed`, `local_agent` and a `filings` list. The flag starts as shown below and becomes true only for international entities whose compliance a local agent handles. These fields make up an item in an entity's `jurisdictions` list within `compliance-tracker.yaml`.

```yaml
        agent_managed: false   # set true for international entities where a local agent handles compliance
        local_agent: "[name or null]"
```